A backend developer who has just started using Claude Code keeps hearing colleagues say they added several new abilities in one step. She wants to know what they installed and how they did it.

They installed plugins. The plugins reference of the claude-automation-recommender skill defines them this way: "Plugins are installable collections of skills, commands, agents, and hooks." That skill is part of the claude-code-setup plugin in the GitHub repository anthropics/claude-plugins-official. Because a plugin is a collection, a single install can bring related pieces together. The official plugin commit-commands, for example, provides both `/commit` and `/commit-push-pr`.

Installation goes through the `/plugin install` command, followed by the plugin's name:

```bash
/plugin install <plugin-name>
```

To get the Git commands above, she would run `/plugin install commit-commands`.